**Holding Claude for M365 users in "Ask before edits"**

An admin can lock users of Claude's Office add-ins into "Ask before edits", which makes both "Accept all edits" and "Skip all permissions" unavailable and returns anyone using them to the asking mode. The lock does not erase the mode stored on each device: that mode comes back wherever the setting doesn't reach, such as an uncovered user or file, and once the setting is removed. Nor does it change "Always allow" choices for connectors or "Always allow mailbox search" in Outlook. The `disabled_features` slug for this is `permission_mode.accept_all_edits`.